Compaction in the background is an option of compaction on demand, in beta on the Claude API. The summary request runs while work continues, and the application swaps the returned block in when it arrives. It can be combined with keeping recent turns word for word. Compaction at a token threshold has no background mode, because it runs inside the request that reaches the threshold.